After 60 idle seconds, the default idle limit, a self-hosted worker for Claude Managed Agents wraps up the session's memory stores; it does the same when the session ends. It gets at most 60 seconds to finish syncing, and changes that haven't been uploaded within that window are gone. The directories the worker made for the stores are then deleted from the filesystem. This closing step, part of the beta support for memory in self-hosted sandboxes, is called the final sync.